Two storage fields appear one after the other, and to the developer of a mining company's internal maintenance-log assistant the second looks like a duplicate. It isn't. A workspace that uses Enterprise Frontier Safeguards (EFS, in beta) on Claude Platform on AWS needs the company's bucket selected under both, because they carry different data.

**Sealed Safety Data storage** decides where Anthropic sends Sealed Safety Data, which consists of prompts, responses, and model reasoning. It is encrypted in Anthropic's format, so the company's team can't read it, even though the bucket is theirs.

**Safety Case and Transcript storage** decides where Anthropic sends the material meant for the team's eyes: Transcripts and Safety Cases. With EFS, the company's own people review Safety Cases.

Both settings are on the workspace's Data retention page in the Claude Console. The developer picks the bucket in each field before the single save at the end.